Container charges in the claude-quickstarts Cloudflare Containers demo land on the Cloudflare bill of whoever deployed the Worker, regardless of who created the session. Getting a container takes only the ability to create a session in that workspace using the demo's `environment_id`. The README states the principle in one sentence: "The environment is the unit of trust."